On a shared build machine, Tomás wants a quick list of the tools that his team's Model Context Protocol (MCP) server offers. The machine has Docker, and he would rather run one throwaway command than open a browser interface.

The MCP Inspector's Docker image defaults to the web interface, but passing `--cli` runs its command-line mode instead:

```bash
docker run --rm ghcr.io/modelcontextprotocol/inspector --cli <target> --method tools/list
```

Here `<target>` is an ad-hoc target, meaning a server described directly on the command line. It takes one of two forms: a positional stdio command, which the Inspector spawns as a process, or `--server-url <url> --transport http` for an HTTP server. The team's server speaks HTTP, so Tomás runs:

```bash
docker run --rm ghcr.io/modelcontextprotocol/inspector --cli \
  --server-url https://api.example.com/mcp --transport http --method tools/list
```